Chloe administers Claude Code for a consultancy where engineers install many extensions. She wants to see which ones drive API usage, and one row in her report just says "third-party".

Claude Code's OpenTelemetry `claude_code.api_request` event attributes each request through `agent.name`, `skill.name`, `plugin.name`, `marketplace.name`, `mcp_server.name` and `mcp_tool.name`. Grouping on these shows which skill, plugin, agent or MCP tool a request is tied to.

Such a row can come from redaction. When a mod from outside the official marketplace and the built-in bundle calls `$.model`, the event includes `marketplace.name`, but its value is replaced with `"third-party"`. To see the real marketplace name for those calls, Chloe sets this variable in the environment that runs Claude Code:

```bash
export OTEL_LOG_TOOL_DETAILS=1
```